R&D expense is one of the items in the financials query of the Corp Dev reference in the S&P Global tear-sheet skill, listed alongside revenue, gross profit, EBITDA, operating income, net income, capex, free cash flow, total debt, and cash and equivalents. The skill singles out research and development spending as especially important for this audience. Its reason is that corporate development teams want to understand how much the target invests in intellectual property (IP).